**A teammate claims that caching a long Claude conversation means rewriting the entire history to cache every turn, at the write premium. True?**

Your teammate is describing a broken loop, not a working one. Claude prompt cache writes bill only the delta past the highest cache hit, meaning the tokens that come after the furthest point the request could read from cache.

Take turn ten of a steady multi-turn conversation. The request should read everything accumulated so far and write only what the last turn added, so the roughly 1.25× write premium applies to that small addition. You can confirm it in the response `usage` object: `cache_read_input_tokens` should hold the prior history, and `cache_creation_input_tokens` should stay small relative to the conversation.